**Why a recursive delete is blocked despite an ask rule**

A recursive delete covered by an ask rule can be blocked first, with the rule's prompt appearing only after you allow a retry. This happens when the safety check flags the delete, in places where a blocked command can be allowed. The behavior belongs to Claude Code's auto mode and dates from release 2.1.352 on December 17, 2026.